Just over half of a client base exceeding 26 million people bank almost entirely through a single app instead of visiting a branch. Responsibility for that app rests with roughly 150 engineers, drawn from a technology team of about 1,000, who rebuilt it on Amazon Web Services. The bank in question is Capitec, which ranks among South Africa's largest by client volume and whose use of Claude is described in a customer case study.